The Atlan plugin for Claude Code needs one authentication step after it is installed. The user runs this command in Claude Code:

```
/mcp
```

Running it opens a browser-based login flow. Once the login is complete, the user can interact with their Atlan data catalog using natural language prompts. The plugin authenticates with OAuth 2.1 and does not require API keys.